# Worked Example: Displaying and Analyzing the Same Zoom Video Stream

Suppose a Windows application built on the Zoom Video SDK must show a user's video in a window and also run AI processing on it. The Windows Video SDK guide in the partner-built Zoom plugin, part of Anthropic's knowledge-work-plugins repository, supplies what is needed to design this.

**The display requirement.** The guide recommends the Canvas API, in which the SDK renders to the application's window, for standard video display.

**The processing requirement.** The Canvas API cannot meet it. In the guide's comparison it offers no frame access, custom effects, AI processing or recording. The Raw Data Pipe, which hands frames to a delegate object written by the application, offers all four, with frames in YUV420. The guide says to use the pipe only when frame-level access is needed for AI, effects or custom recording, and this application meets that condition.

**The design.** Both paths can run simultaneously, which the guide calls the hybrid approach:

```cpp
// Use Canvas for display
user->GetVideoCanvas()->subscribeWithView(displayHwnd, aspect, resolution);

// Use Raw Data for processing (different delegate)
user->GetVideoPipe()->subscribe(ZoomVideoSDKResolution_360P, processingDelegate);
```

The SDK draws into `displayHwnd`, while `processingDelegate` receives the raw frames. The second call requests `ZoomVideoSDKResolution_360P`, which is 640x360, in line with the guide's tip to use a lower resolution for processing to reduce CPU load.

AI/ML processing is one of five Raw Data Pipe advantages that the guide names. The other four are full access to raw YUV frames, custom video effects, recording to custom formats and compositing of multiple streams.